The order-confirmation writer at a beekeeping supply store began failing on every Messages API call after its model changed from Claude Sonnet 5.5 to `claude-sonnet-5-6`. The job had always skipped reasoning. The log shows a 400 `invalid_request_error`:

```text
"thinking.type.between_tools" is not supported for this model. Use "thinking.type.adaptive" and to minimize thinking, set "output_config.effort" to "low".
```

Trying the other off switch won't help. Claude Sonnet 5.6 rejects `"disabled"` in the same way, with a message that begins `"thinking.type.disabled" is not supported for this model`. Each error names the type that was refused and then states the fix.

Following it means sending `thinking={"type": "adaptive"}`, under which the model determines when and how much to think, along with `output_config={"effort": "low"}`. Thinking uses output tokens, so the developer also raises `max_tokens` and handles thinking blocks in the response.